**Q: Checking my reading of Claude Code Action's triage example: the labeling command has no issue number in it because the number comes from the workflow event. Correct?**

Correct. In the Issue Auto-Triage and Labeling example from the Claude Code Action solutions guide, the prompt tells Claude to add the appropriate labels, based on its analysis, with this command:

```
./scripts/edit-issue-labels.sh --add-label "label1" --add-label "label2"
```

The prompt notes in parentheses that "the issue number is read automatically from the workflow event", which in this workflow is an issue being opened. Each label gets its own `--add-label` flag, and `label1` and `label2` stand in for the labels that Claude picks. The script `scripts/edit-issue-labels.sh` has to be present in your repository.